**I found a vulnerability in one of the claude-tag-plugins. Where do I send it?**

Report it through HackerOne. The SECURITY.md file of the GitHub repository anthropics/claude-tag-plugins, which Anthropic maintains, says that Anthropic's security program is managed on HackerOne. It asks that any validated vulnerability in the repository's functionality be reported through the HackerOne submission form, at this address:

https://hackerone.com/4f1f16ba-10d3-4d09-9ecc-c721aad90f24/embedded_submissions/new

The request is worded for validated vulnerabilities, so confirm that the issue is real before you submit it. The repository holds plugins that connect the @claude agent to common SaaS services, among them Asana, BigQuery, Confluence, Datadog and Google Drive, with each service packaged as its own plugin.